**Changing effort for one Claude Code session without editing settings**

To run a single session at a different effort level than the default in a settings file, start Claude Code with the `--effort` flag, which beats the `effortLevel` key for that session. If the flag seems to have no effect, check the environment: a value in `CLAUDE_CODE_EFFORT_LEVEL` wins over the flag as well as the key. From strongest to weakest, the order is `CLAUDE_CODE_EFFORT_LEVEL`, then `--effort`, then `effortLevel`.